`tls handshake failed` is the message that the proxy in an MCP tunnel stack logs when Anthropic rejects the proxy's certificate. The rejection happens during inner TLS, the TLS session that runs from Anthropic to your proxy. In MCP tunnels on Claude Platform (research preview), inner TLS is the second of three layers to diagnose, after the outbound connection to the tunnel edge and before routing and IP validation toward the upstream MCP server.